A skilled engineer who notices something unusual in code does not follow a script, but digs deeper, examines context and traces history. That picture of code review as investigation, set against the fixed checklist, is the view that Anthropic's case study attributes to Greptile, an AI code review company. Its CEO, Daksh Gupta, said the team wanted a "truly multi-hop and autonomous" system, one in which each step surfaces new information and the following step builds on it, with no rigid flowchart dictating the order.